Prompts first written for other AI models may need adapting, and hand-written prompts may need optimizing. Anthropic says both jobs are ideal uses for the prompt improvement feature in the Anthropic Console, which takes an existing prompt and refines it automatically by applying advanced prompt engineering techniques.